**Q: What actually happens between my prompt and the answer when Claude has both web search and web fetch? My prompt asks for recent quantum computing articles plus a deep look at the best one.**

One Messages API request covers the whole task when both tools are in `tools`. With a model such as `claude-opus-5-6` and the prompt "Find recent articles about quantum computing and analyze the most relevant one in detail", Claude works in four steps:

1. It runs web search to find relevant articles.
2. It selects the most promising results.
3. It retrieves their full content with web fetch.
4. It writes a detailed analysis with citations.

Search supplies the candidate URLs, and fetch supplies the complete content to analyze. Enable citations for fetched content with `"citations": {"enabled": true}` on the `web_fetch` tool entry.